**Letter to a new teammate about message threads**

You asked where to look up our agents' threads. No such place exists, so here is the background.

Message threads are a beta feature of the Messages API, turned on with the `message-threads-2026-08-12` header and a `thread` parameter. After the first request, the server remembers the conversation for a short time and we send only new messages. The feature runs on the Claude API, Claude Platform on AWS, Claude Models on Google Cloud (Anthropic managed), and Claude in Microsoft Foundry. It leaves pricing and rate limits as they are. What it offers is smaller requests and a lower, steadier time to first token in long conversations.

The API has no call to list threads, read one, or delete one. You can't open a thread to debug it, and you have no cleanup job to write, because the API deletes each thread no more than 1 hour after its last use.

While it lives, a thread holds three things: the conversation that the API sends to the model, the `system` and `tools` from the create request, and a fingerprint of the fixed fields that the API uses to check later requests. Files are held by reference only. Any file that a conversation uses has to stay available for as long as we keep using that thread.

One point surprises people. The thread sits in memory, encrypted under a server-managed key, and is never written to durable storage. Even so, message threads are not eligible for zero data retention (ZDR). Using them has no effect on the use of other features that are ZDR eligible.